**Inference hooks, threads, fallback and tool changes under async tools**

Inference hooks are available only to Claude Enterprise organizations, which makes them a matter of organization type for anyone using async tools on the Claude Messages API. Message threads work with async tools, but with limits, and server-side fallback is likewise supported only with limits. Mid-conversation tool changes, which add or withdraw a tool during a conversation, are supported.